A staff engineer gave a well-received talk about her AI-assisted workflow, but colleagues in other departments never heard it, and she wants the lesson to travel further. DoorDash co-founder and CTO Andy Fang addressed this in an Office Hours conversation with Boris Cherny, creator of Claude Code at Anthropic. DoorDash, he said, tries as much as possible to get people to produce written artifacts, meaning written accounts of their AI workflows. An all-hands meeting or a team Slack channel can carry the discussion, but Fang said a written artifact is something he can share with the entire company. He also called the format scalable because agents can pick it up and learn from it. Fang said DoorDash had seen some success this way, while admitting that it is hard to enforce uniformly in an organization of DoorDash's size.